A solo developer runs a text adventure game directly on the Claude API. Campaigns grow long, and he needs to pick a model that lets early chapters be summarized while the narrator's recent reasoning still counts.

The feature he needs is compaction with preserved thinking. The API writes a summary that stands in for older messages, and thinking blocks in the turns kept after it can stay valid. On the Claude API it is in beta through the Messages API on nine models:

- Claude Fable 5.2 and Claude Fable 5.1
- Claude Mythos 5.2 and Claude Mythos 5.1
- Claude Opus 5.6 and Claude Opus 5.5
- Claude Sonnet 5.6 and Claude Sonnet 5.5
- Claude Haiku 5.5

He chooses one, sends the `compact-2026-09-04` beta header, and can send every compaction request to that same model, since each must run on a model with preserved thinking.